**Q: Rolling back Anthropic Sandbox Runtime (srt) on Windows: just run the older release's installer over the top?**

Not if the newer release is one that keeps write grants on project directories between sessions (setup version 3). An older release's install does not know about those grants and does not remove them, and under its token they would let any sandboxed command write those directories.

First run `windows-uninstall` with the newer release. Alternatively, run this as each user who ran sandboxed sessions:

```powershell
srt-win acl forget --all
```

Then install the older release. To see which directories still carry a grant, run the command below and look under `persistent_grants.roots`:

```powershell
srt-win user status
```